# Questions and answers about stalled file edits in Claude Code

**I accepted a diff in VS Code, and Claude Code reported `their editor did not confirm in time that it had saved their own changes to the file`. What now?**

Two steps, in this order: save the file in VS Code, then ask Claude to make the edit again.

**An error includes the words `in one call, so a Write could lose`. Is the change impossible?**

No. Write, Read and Edit are Claude Code's file tools, and either of two requests gets past this message. You can have Claude read the entire file in a single Read call, or you can tell it to use Edit.

**Claude Code says something `holds characters that you can't see or type`. Should they stay?**

That choice belongs to you. Give Claude an explicit instruction, either "keep those characters" or "remove those characters".

**My file triggers `File is UTF-16 big-endian (it starts FE FF), which these tools cannot write`. How does Claude change it?**

Through the shell. Ask for a shell command that makes the change and keeps the file's encoding. A request might read: "Make this change with a shell command, and keep the file in its current encoding." The same request answers `File has NUL bytes in its first 8 KB`.

**Which of these need action from me outside the conversation?**

Only the VS Code message does, because you save the file in the editor yourself. The others are settled by what you tell Claude in your next prompt.